A QA engineer is writing tests for a routine that checks Model Context Protocol (MCP) tool names. She needs known-good samples that cover different styles rather than names she made up herself.

SEP-986, the MCP proposal on tool name format created on 2025-07-16, gives four examples of valid tool names:

```
getUser
user-profile/update
DATA_EXPORT_v2
admin.tools.list
```

The first mixes lowercase and uppercase letters with no separator. The second combines a dash with a forward slash. The third uses capitals, underscores and a digit, and the fourth builds a hierarchy with dots. A checker that implements the SEP-986 format should accept all four.

The proposal has Final status and is preserved as a historical record, so before treating these samples as current test cases she should compare them with the current MCP specification and its changelog, which are authoritative.